**Was the dashboard template in the IRC's Burkina Faso pilot meant for engineers to maintain?**

No, the test was whether it could work without them. Kristy Crabtree of the International Rescue Committee (IRC) told Anthropic that the aim was to see if the IRC could make a custom visualization template that could be applied and modified at facility level by a measurement specialist with no coding or engineering experience. The IRC asked the Burkina Faso team to come up with indicators that it commonly tracks. Crabtree said they then worked on the template with that team, and it became an HTML dashboard, built with Claude.